A team that already collects OpenTelemetry (OTEL) events from Cowork or Claude Code may consider using that pipeline to gather prompts and responses as well. It can work, since OTEL is capable of capturing both. Anthropic nonetheless advises a different tool for getting at what was said in those sessions, one that holds per-session transcripts on Anthropic's side and hands them over afterward. That tool is the Compliance API, whose local and remote session endpoints cover Claude Enterprise sessions.